The status code helps to diagnose a failed attempt to read a Plugin from a child organization through the Claude API. A 400 follows from a malformed organization value, one that is not a UUID and does not take the `org_`-prefixed form. A 404 follows when the organization named lies outside the children of the key's parent, or is one where the Plugins API (limited to Claude Enterprise, without HIPAA readiness enabled) is unavailable. Both responses concern `organization_id`, the query parameter of Get Plugin, `GET /v1/organizations/plugins/{plugin_id}`.